The memo template of the ip-legal clearance skill, in Anthropic's claude-for-legal repository, has six sections: Proposed mark, Knockout issues, Similar marks check, Confusion factors (flags for attorney review), Recommended next steps, and Citation verification. Under Proposed mark, the memo records the exact mark, the mark type (word, design or composite), the goods or services, the Nice classes and the jurisdictions. It also names the confusion test applied, whether du Pont, Polaroid, Sleekcraft or another, with the reason that test is the right one.